Core Maintainers in the Model Context Protocol (MCP) project must approve three kinds of change that the Governance Working Group works on: material governance changes, revisions to the content of the Code of Conduct, and structural changes to the contributor ladder, the tiers through which contributors advance. The approval follows the route that the Governance Working Group's charter sets under Authority & Decision Rights.